**Moving toward the cost-intelligence frontier, or along it**

Picture cost and intelligence as a frontier where one buys the other. Some changes on Claude Platform move a workload toward that frontier by cutting spend at equal quality. These are caching prompts, trimming tokens, auditing the prompt against the running model and batching work, collectively called free wins. Other changes slide a workload along the frontier: picking a different model or effort level, capping output, setting session budgets, showing an elapsed-time clock or combining several models. Those are called tradeoffs. Whichever kind is used, the workspace spend limit remains the final safeguard.